**Link badges in the Claude Code footer**

*I saw someone with little link badges in the footer row of Claude Code. What controls that, and can an admin set it up rather than each of us doing it?*

The setting you want is `footerLinksRegexes`. Claude Code 2.1.176 (June 12, 2026) added it to show link badges in the footer row, with the badges matched by regular expression. It can be configured in two places: user settings, for your own setup, or managed settings, which is the route for your admin. You'll need version 2.1.176 or later for the setting, and `claude --version` tells you what you're running.